"Faster model" and "faster task" are separate claims on the Claude API. A Claude model with a higher output speed produces tokens at a greater rate, but the time to finish a task also depends on how many tokens it writes and how many calls it needs. One that writes several times as many tokens, or takes more calls to reach the answer, can give back the speed advantage it started with. Seconds per completed task on an eval shows whether the gain survived.